Subject, audience, issuer, JWKS and lifetime are the things to check when an OIDC JWT exchange fails while installing a Claude Platform MCP tunnel (research preview). The list matches that of Workload Identity Federation. This exchange passes through your federation rule and is how authentication to the Tunnels API takes place. The piece performing it is the tunnel's setup component, deployed as the `setup` service on Compose or as a Job on Helm.